An owner of a new Claude for Government organization needs to know what is left before members can use Claude, what has been handled already, and what is held up by somebody else. One tool answers all three questions: the organization setup wizard. It presents the remaining setup items in sequence, indicates the finished ones, and points out any item that is pending another person's action.